**Can someone give me the URL and click path for generating a Claude API key? I'm walking an intern through it over chat.**

Send these steps, which create a Developer API key for the Claude API:

1. Go to the Claude Console at `platform.claude.com` and sign in, or create an account.
2. Open the API keys page at `platform.claude.com/keys/api-keys`.
3. Click **Create key**. The dialog may first offer other ways to connect; in that case, click **Somewhere else** to continue.
4. Name the key and choose its settings: **Expires**, **Linked account** and **Scope**.
5. Copy the key and store it safely, since the full value appears only once.

Check first that the intern's role allows key creation, or the button may be missing or disabled.